**Review checklist for browser toolset inputs and settings**

An engineer checking browser toolset inputs and configuration in the Claude Messages API can test them against the following rules.

- **Is `scroll_amount` within range?** The `scroll` action counts this optional field in scroll-wheel notches. It cannot be lower than 1 or higher than 10, and the default is 3.

- **Does the JavaScript avoid `return`?** The `javascript_exec` action runs the code in its `text` field inside the page context and gives back whatever the last expression evaluates to. The code should be the expression itself, without `return`. It has access to the DOM, to `window` and to variables defined by the page.

- **Are held keys written like pressed keys?** The `hold_key` action keeps a key or key chord down for a duration before releasing it. It follows the `key` action's naming and joins modifiers to a key with "+", as in "ctrl+a".

- **Is the intended tab being used?** For `type` and `wait`, the optional `tab_id` names the tab to act on, and omitting it means the active tab. The `scroll` and `javascript_exec` inputs carry an optional `tab_id` as well.

- **Does every configuration key name a real member?** `BrowserToolsetConfigs` holds per-member settings for `browser_toolset_20260801`. Each member tool is a valid key, and a member left out runs on its defaults. A key that is not a member is rejected, because the fields make up the full member set of that toolset version, so a misspelled member name fails rather than being ignored.